**Written down twice, still not guaranteed**

Ravi wants the linter run after every file edit in his Claude Code project. He wrote the rule into CLAUDE.md, the project context loaded every session, and repeated it in his output style, the instructions that set Claude's role, tone and response format. He expected two mentions to make it certain.

CLAUDE.md and an output style can be combined, but Claude follows both as instructions, so neither one is enforced. Anything that has to happen every time should be a hook. A hook is a script, HTTP request, MCP tool call, prompt or subagent that Claude Code runs at a lifecycle event, without Claude deciding whether to run it.

Ravi sets up a `PostToolUse` hook to run his linter. He leaves project facts in CLAUDE.md and response preferences in the output style.